The command line was where most of Cyera's go-to-market leaders got stuck when engineers tried to share the agentic AI tool that R&D was using. According to Joe Tustin, the company's Principal Technologist for Applied AI, non-technical colleagues could navigate their file directories in the terminal but were uncomfortable running commands or connecting to Snowflake through an API. This happened before Cyera brought in Claude Cowork, and the tool they were being taught to install, already in use across most of R&D, was Claude Code.